Code inside a Claude Managed Agents sandbox may find a placeholder where it expected an API key. That is the intended behavior when the secret is swapped in at egress, on the way out to the external service. The protection has a limit: if the service returns the secret in its reply, the value becomes visible to the sandbox. The mechanism is the vault credential of kind `environment_variable`, which covers non-MCP uses such as CLIs, SDKs and direct API calls.